The owner of a bike repair shop didn't want to pick a document format, so he left the choice to each tool, asking for whatever suits the job. Now he asks for weekly revenue numbers and wonders what will show up.

In Anthropic's Small Business plugin, that setting is the output preference "Best for skill." When an owner has it, the report-builder skill, which builds recurring reports from a plain-English description, uses the visual artifact for its report page: an HTML page in the house style. The skill gives its reason directly: a report is read on screen and compared week to week.

So the shop owner gets the HTML page, delivered after the chat summary and the XLSX workbook, which it adds to rather than replaces.